**Q: How can I tell ahead of time whether `install-agent-sandbox.sh --replace` will go through when I swap the Agent Sandbox controller for Claude Managed Agents sandboxes?**

Download the manifest from the address that the script's `--help` prints and save a copy as `dry-run.yaml`. In the copy, replace the controller's image with the digest-carrying one that `--help` prints, or with your `--image` copy followed by `@` and that digest. This command changes nothing:

```sh
kubectl --context CONTEXT apply --server-side --dry-run=server -f dry-run.yaml
```

If the cluster refuses an object, do not use `--replace`, because it would stop part way. A line beginning `Warning: failed to migrate` is not a refusal, and an error that the namespace was not found is expected after a first run that stopped part way.